**Client categories in the MCP Extension Support Matrix**

The Extension Support Matrix for the Model Context Protocol (MCP) groups clients into categories, including these three:

- **Host applications**: apps where people use MCP servers directly, such as chat assistants, IDEs and coding agents.
- **Developer tools**: tools for building, testing and debugging MCP servers, such as Postman, MCPJam, MCP Inspector and the mcpc MCP CLI.
- **Frameworks and SDKs**: libraries for building your own MCP client or agent.

A further category covers platforms and gateways, which manage or route connections between clients and servers.